Full control over how an agent behaves was the reason version 0.1.0 of the Claude Agent SDK for Python dropped the Claude Code system prompt from its defaults. After upgrading to that release, an agent no longer received the prompt automatically. Developers who depended on it could bring it back by passing a preset object, with type `preset` and preset name `claude_code`, in the `system_prompt` field:

```python
from claude_agent_sdk import ClaudeAgentOptions

options = ClaudeAgentOptions(
    system_prompt={"type": "preset", "preset": "claude_code"}
)
```